**Should I pull the ID out of the error text to mark which file failed?**

*My Compliance API worker requests `claude_file_...` IDs and sometimes gets this 404:*

```text
File not found: 0d3b8f72-6c1e-4a59-b2de-7f4c9a1e5b60
```

No, keep track of the ID you sent. The value in that message is the file's underlying UUID, not the `claude_file_...` ID from your request, so the two strings will not match.

For a `claude_file_...` ID, both the file endpoints and the generated-file endpoints return this body, with type `not_found_error`. It means the file has been deleted or does not exist in an organization that your key can read. Message text might also be reworded over time, so branch on the status code and `error.type`.